**The customer-serving Claude API organization as the home for user profiles**

The organization that serves your end customers on the Claude API is where all user profiles belong if you also use Amazon Bedrock, Claude Models on Google Cloud (Google managed) or Microsoft Foundry. Two other options should be avoided: a fresh organization for each platform, and a separate organization that you keep for your own usage. With every profile in that one organization, an end customer has a single user profile and a single ID on the Claude API and on all three platforms.